Before swapping models, the maintainer of a spreadsheet formula explainer wants to know what changes silently. The PHP service is moving from Claude Opus 5 to Claude Opus 5.6, and its requests never specify how hard the model should work on an answer.

The value in play is effort, the setting in the Anthropic PHP SDK's `outputConfig:` argument that controls thinking depth on Claude Opus 5.6. Its default depends on the model. Claude Opus 5 defaults to `high`. Claude Opus 5.6, Claude Sonnet 5.6 and Claude Opus 5.5 default to `medium`.

Changing only the model ID to `claude-opus-5-6` therefore moves these requests from `high` effort to `medium`. If the maintainer wants the level to stay at `high`, the fix is to set effort explicitly in `outputConfig:`. A move to Sonnet 5.6 or Opus 5.5 would call for the same step.